**Does Anthropic use one read/write policy for retained data in our EFS bucket? That's how I'd have built it.**

No, the S3 setup for Enterprise Frontier Safeguards (EFS) on Claude Platform separates the two jobs.

- `anthropic-ingest` writes. It allows `s3:PutObject`, `s3:AbortMultipartUpload` and `s3:ListMultipartUploadParts` on `slab/` and `media/`, plus `kms:GenerateDataKey` and `kms:Decrypt`.
- `anthropic-read` reads. It allows `s3:GetObject` and `s3:GetObjectVersion` on `slab/`, `media/` and `slab-manifest/`, with `s3:ListBucket` and `s3:ListBucketVersions` limited to those prefixes. Its only KMS action is `kms:Decrypt`.

Every S3 grant also covers the same folders under `safeguards-data/`. The KMS grants name only the bucket's key, and a `kms:ViaService` condition makes them work only through S3.